**Q: Our vendor says it only trains on "anonymized" data, so I figure we're covered. Would Anthropic's SaaS review skill accept that?**

Not on the word alone. The saas-msa-review skill (commercial-legal plugin, claude-for-legal repository) says "anonymized" without a definition is weak. It has Claude ask what the standard is, whether it meets GDPR Recital 26, HIPAA Safe Harbor or another named standard, and whether it is reversible. A separate step covers competitive contamination. If the vendor also serves your competitors, the skill warns that training on your data could leak competitive intelligence into outputs those competitors see, so Claude checks whether the vendor gives a competitive isolation commitment.